An agency developer runs three agents: one drafts a migration plan, one edits templates all day, and one runs overnight with nobody there to answer questions. She wants each to have a different amount of freedom without writing three approval systems.

The TypeScript Agent SDK's `PermissionMode` type controls tool execution and has six values:

- `"default"`: standard permission behavior.
- `"acceptEdits"`: auto-accepts file edits.
- `"bypassPermissions"`: bypasses most permission checks, though some controls still apply.
- `"plan"`: planning mode, where Claude explores and plans.
- `"dontAsk"`: denies calls that would otherwise prompt.
- `"auto"`: a model classifier reviews actions such as shell commands and network requests.

The migration agent fits `"plan"`, and the template editor fits `"acceptEdits"`. For the overnight job, `"dontAsk"` turns would-be prompts into denials, which matters because permission prompts don't time out.